A developer building a recipe-sharing site wants to add a shipping checklist and a helper script to her GitHub repository so that her agent finds them without extra configuration. She isn't sure where the files belong.

Claude Managed Agents (beta) looks for repository skills, meaning instruction folders that an agent uses when relevant, at exactly `.claude/skills/<skill-name>/SKILL.md`. The `.claude` directory sits at the repository root, and each skill is one directory level deep inside `skills`. Supporting files go within the skill's own folder:

```
your-repo/
  .claude/
    skills/
      code-review/
        SKILL.md
      release-process/
        SKILL.md
        scripts/
          run_checks.sh
  src/
```

Her checklist becomes `.claude/skills/release-process/SKILL.md`, and the script ships as `.claude/skills/release-process/scripts/run_checks.sh`. A session in a cloud sandbox that mounts the repository with a `github_repository` resource discovers the skill at session start.